**No logs from a tool call on a modern MCP Inspector connection**

A tool call that yields no logs in the MCP Inspector is not necessarily a bug. On a connection using the 2026-07-28 MCP revision, servers log only for requests that opt in, so check the request body in the Network tab for the `logLevel` key. If it is missing, the Logs tab's level may be set to **Off**, and selecting a level adds it to all later requests. Both cases can be tried with `test-servers/configs/logging-modern-http.json`. The control is named **Log Level per Request**.